Ines runs an editing tool in which writers flip between a "drafter" agent and a "reviewer" agent. Her first version ended the session and opened a new one at each flip.

`applyFlagSettings()` in the Claude Agent SDK for TypeScript can make the switch inside a running session. Version 0.3.161 made it live-apply `agent` changes: switching the active agent, or passing `null` to reset it, takes effect on the next turn. Her interface should reflect that timing and show the new agent from the following turn.

The `null` convention came earlier. Version 0.2.132 added support for `null` on top-level keys to clear flag-settings overrides. Ines therefore calls `applyFlagSettings()` with `agent` set to the reviewer when a writer flips the toggle, and with `agent` set to `null` for her reset button. Live agent switching needs 0.3.161 or later.